Seeing `0 skills` after reloading plugins on an older Claude Code release doesn't necessarily mean that a plugin's skills are missing. The `SKILL.md` skills could load successfully while the summary left them out, because only entries under the plugin's `commands/` were counted. This counting applied to the `/reload-plugins` summary in versions earlier than v2.1.246.